During an outage, an incident coordinator at a software company needs her teammates to know what one troubled machine has been reporting. The alert records live in one system and the team talks in another, so she usually copies details across by hand.

Her company manages devices in LogMeIn Resolve, and the Resolve connector for Claude can be combined with a user's other tools. The marketplace listing names connecting Resolve to other tools as one of the connector's uses and gives this example request:

"Check this device's alert history in Resolve, then post a summary to our incident channel in Slack."

That single request spans two products: the alert history comes from Resolve, and the summary goes to Slack. The Resolve side requires a LogMeIn Resolve account and stays within the signed-in technician's existing Resolve permissions.